**Q: When does `escape_possible` get set in the claude-for-manufacturing NCR contract?**

It is true when two conditions hold. First, `escape_occurred` (parts placed at or past a customer) is false only because a customer location is `checked: false`. Second, the evidence makes shipment plausible: orders for the suspect parts promised before today, a shipped or partly fulfilled status, or a customer named on the nonconformance report (NCR). Setting it makes `verify_shipment_action` required, which is the named check that settles whether parts shipped. The contract's example reads: "Confirm in NetSuite or with shipping whether any of WO-88412/413/414 shipped on Example Hydraulics's 7 and 19 Sep orders".